**Worked example: adding push to a Flutter app with the OneSignal plugin**

A developer has a Flutter app and wants push notifications through OneSignal. Flutter is one of the project types supported by the OneSignal plugin for Claude Code, alongside web, iOS, Android, React Native, Expo, Cordova, Ionic, Capacitor and Unity. The stages below follow the plugin's marketplace listing.

**The request.** The developer points Claude at the project and types "set up OneSignal".

**Setup.** That phrase triggers the setup skill, which reads the project to detect the platform or framework, here Flutter. It installs and sets up the OneSignal SDK, adds a debug-only verification helper, and guides the developer through uploading push credentials.

**Credentials.** Suppose the developer has an APNs .p8 key from Apple and a service-account JSON for Firebase Cloud Messaging (FCM). The credentials skill can upload either kind of file to OneSignal. For a web project it could upload a Site URL, and it offers guided setup for Safari certificates, email SPF/DKIM/DMARC DNS records and SMS sender registration.

**Verify.** The verify skill tests the integration end to end. It builds and runs the app, then waits until the first real device subscription registers. Once one has, it sends a real test push and confirms server-side, on OneSignal's end, that the message was delivered.

**The result.** Taken together, the stages match the plugin's overall promise: detect the platform, install and initialize the SDK, set up push credentials, and prove the integration by sending a real test notification to the developer's device.